The coordinator of a neighborhood council's online meetings wants to know why attendees drop out: whether they left on their own, gave up while waiting, or were removed. The council's site embeds meetings with Client View of the Zoom Meeting SDK for Web.

The `onUserLeave` event answers this through `data.reasonCode`. The `zoom-meeting-sdk-web` skill in Anthropic's knowledge-work-plugins repository gives these values:

- 0: OTHER
- 1: HOST_ENDED_MEETING
- 2: SELF_LEAVE_FROM_IN_MEETING
- 3: SELF_LEAVE_FROM_WAITING_ROOM
- 4: SELF_LEAVE_FROM_WAITING_FOR_HOST_START
- 5: MEETING_TRANSFER
- 6: KICK_OUT_FROM_MEETING
- 7: KICK_OUT_FROM_WAITING_ROOM
- 8: LEAVE_FROM_DISCLAIMER

Codes 3 and 4 mark people who left while waiting, and codes 6 and 7 mark removals.

```javascript
ZoomMtg.inMeetingServiceListener('onUserLeave', (data) => {
  console.log('User left:', data.reasonCode);
});
```